**Verifying an analysis before you rely on it**

Before a number goes into a manuscript, a figure goes to a journal, or a finding shapes the choice of the next experiment, the researcher should verify it. That caution applies to output from Claude Science, the set of scientific research tools that can be turned on in Claude. The reason is that Claude can make mistakes. Research, publication, and decisions are the three uses where results from Claude Science should be checked first.